**Why a timeout doesn't stop a stuck async call**

A job that never finishes isn't ended by a wait running out, because Claude can simply call `wait` again. With async tools in the Claude API, on models that support them, giving up requires your application to end the call itself. What a timeout bounds is one period of holding the wait call unanswered. If nothing has been set, that period is unbounded, and a limit of your own is worth considering. When both values exist, the lower one applies: Claude's `timeout_seconds` input or the wait tool's `max_wait_seconds` field.

```json
{ "type": "wait_20261101", "name": "wait", "max_wait_seconds": 600 }
```